Three Fable models (Claude Fable 5.2, 5.1 and 5), two Mythos models (Claude Mythos 5.2 and 5.1), three Opus models (Claude Opus 5.6, 5.5 and 5) and two Sonnet models (Claude Sonnet 5.6 and 5.5) support cheaper retries after a refusal. That full set applies on Microsoft Foundry when hosted on Anthropic, on both the Anthropic managed and Google managed versions of Claude Models on Google Cloud, and on the Claude API. The feature behind it is fallback credit, in beta on the Messages API.